**Is the Files API upload-and-forget?**

*I was under the impression that once a file goes up to Claude from Rust, my only other option is downloading. I'd like an admin screen that shows stored files, their details, and a remove button. Possible?*

Yes, the Anthropic Rust SDK covers all three parts of that screen. Besides `upload` and `download`, `client.files()` has three methods for managing files:

- `list` supplies the overview of files.
- `retrieve_metadata` supplies a file's details.
- `delete` sits behind the remove button.

That makes five methods in total on `client.files()`, and none of them needs a beta header. If the screen also offers to save a file that Claude created, use `client.files().download(file_id).await?.save_to(path).await?`, and choose `path` yourself because it gets overwritten.